Paxton Legal Research, a connector for U.S. legal research in Claude, goes beyond returning search results. Its users can open source links and retrieve the full source text of what they find. For cases, they can inspect citation relationships, along with status information where it is available. Paxton's listing says "available status information", so it does not promise status information for every case.